**Q: Once tres-rollup-rules spots a big group of sub-transactions, how does it look inside it?**

It breaks each significant group down by method. This skill from the TRES Finance plugin for Claude Code filters on wallet, asset and direction, leaves out rolled-up sub-transactions, and aggregates the count plus the average and maximum amount:

```graphql
query DrillMethod($ts_Gte: DateTime, $ts_Lte: DateTime, $belongsTo_In: [ID], $asset_In: [ID], $balanceFactor: Float) {
  subTransaction(
    timestamp_Gte: $ts_Gte, timestamp_Lte: $ts_Lte,
    belongsTo_In: $belongsTo_In, asset_In: $asset_In, balanceFactor: $balanceFactor,
    excludeRollups: true,
    groupBy: ["tx__method_id"],
    aggregations: [
      { field: id, function: COUNT, alias: "count" },
      { field: amount, function: AVG, alias: "avgAmount" },
      { field: amount, function: MAX, alias: "maxAmount" }
    ]
  ) {
    groupedAggregations { groupKey results { alias value } }
  }
}
```

An optional repeat with `groupBy: ["type"]` shows whether one sub-transaction type dominates. That check is useful only when a rule narrowed by `subtxType` is intended.